A mod that hooks tool calls raises the version requirement for Code Mode in Claude Code to v2.1.327 or later. Code Mode is the experimental feature in which Claude writes JavaScript that makes several tool calls in one step. A user on the `stable` release channel may find that an update doesn't reach v2.1.327. The fix in that case is to switch to the `latest` channel.